If a production agent on the Claude API starts running different Agent Skill content right after a colleague in the workspace uploads a new Skill version, look at the Skill's entry in the `container` parameter. An entry with no `version`, or with `"version": "latest"`, always resolves to the most recent upload. That automatic pickup is useful while you are actively developing a Skill, which is the situation `"latest"` is meant for.